A data engineer at a retail chain runs a background service that calls Zoom with no person signed in. It works right after she pastes in a fresh credential and fails again soon afterwards. She wants to stop replacing it by hand.

Her service uses Server-to-Server OAuth, the Zoom app type for backend automation with no user consent screen, and its access tokens expire quickly. The Token + Scope Playbook in the partner-built Zoom plugin, found in Anthropic's knowledge-work-plugins repository, gives its advice for these tokens under "Token Expiry and Refresh": "refresh on the server and cache with a buffer."

For her service, that means the server does the refreshing and keeps the token cached, leaving a buffer for expiry. The error `"Access token is expired"` is among the common Zoom REST API failures that the playbook covers.